**Swapping one string for another in a file (TypeScript Agent SDK)**

When an agent built on the TypeScript Agent SDK needs to replace an exact piece of text in a file, it supplies the file's path, the text to find and the text to put in its place. All three values are mandatory strings, and a boolean `replace_all` may be added. The tool that takes this input is `Edit`, typed as `FileEditInput`:

```typescript
const input: FileEditInput = {
  file_path: "src/config.ts",
  old_string: "retries = 3",
  new_string: "retries = 5",
};
```

Matching is exact string replacement.